An investment banker has finished profiling each company in a sector, but her client asks what is happening around them: who has been buying whom, who is raising money and whether regulators are moving.

Step 8, strategic context, of the competitive-analysis skill in Anthropic's anthropics/financial-services repository covers that ground. It has four parts: M&A (mergers and acquisitions) transactions, with their multiples and rationale; partnership trends; capital raising patterns; and regulatory developments. The format for the M&A transaction table is kept in a separate file, `references/schemas.md`, which the skill directs Claude to consult. Step 8 comes after the side-by-side comparison in Step 7 and just before the synthesis in Step 9. For the banker's deck, it would record deals in the sector with both the multiple and the reason behind each one.